The `system` prompt of a self-delegating coordinator in Claude Managed Agents (beta) describes how the agent should delegate. A self-delegating coordinator is an agent whose `multiagent` roster includes `{"type": "self"}`, so it can spawn copies of itself. An example instruction for a research assistant is: "When a request splits into independent sub-questions, delegate each to a copy of yourself, one self-contained task per copy, then verify and combine their reports."